**`Can't list this host's sessions.`**

`Can't list this host's sessions.` is an error from `/resume` in a Claude Desktop SSH remote session, shown when the list of saved sessions fails to load. It means that the host doesn't hold the session to Amazon Bedrock. Start with the host's managed settings, and see whether they lack both `"parentSettingsBehavior": "merge"` and an `allowedProviders` list. For any other cause, check the log.